"It'll give up after an hour or so," says the developer of a genealogy-research agent when a tool call pauses for approval and the reviewer is away on holiday. The session has already assembled a folder of family-tree drafts in its sandbox.

That assumption is wrong for Claude Managed Agents on Amazon Bedrock (beta). When a call waits, the session waits with no time limit. Only the client ends the pause, either by responding to the confirmation request or by interrupting the session.

The drafts are the part at risk. This session runs on Amazon Bedrock AgentCore Runtime, which runs the built-in tools in the developer's AWS account and gives each session its own container. A long wait can outlast that container and the files in it. The application therefore needs its own plan for unanswered calls: get someone to respond, or interrupt the session.